**Extending a working summary loop when thinking blocks are sent back**

A team has a basic loop for Claude's on-demand compaction (beta) and wants two improvements: the newest exchanges should remain verbatim, and the chat should keep moving while the summary is produced. Both are possible, separately or combined. Because this application returns thinking blocks in its requests, either change means it must also account for preserved thinking. The first improvement is called "compaction that keeps recent turns", and the second is "compaction in the background".